A warehouse inventory assistant in .NET has helper methods that pass message bodies around by type name. Once its developer installs version 13.0.0 of the `Anthropic` package, the Claude API's C# SDK for API version `2026-10-21`, those type names are gone, and beta code that sets two extra properties on a general message object needs rework as well.

The classes that hold a message's `Content` were renamed:

| v12 | v13 |
| --- | --- |
| `MessageParamContent` | `MessageContentParam` |
| `BetaMessageParamContent` | `BetaMessageContentParam` |

Updating the helpers' signatures to the right-hand names resolves the first problem.

The second comes from messages being split into one class per role. The beta properties `ClearAt` and `OutputConfig` now belong to `BetaSystemMessageParam` alone, the class for a beta system message. `BetaUserMessageParam` and `BetaAssistantMessageParam` do not have them, so code that sets either property has to build a `BetaSystemMessageParam`.